**Stress-testing a financial plan with Claude Opus 5.5**

A retirement plan depends on variables that affect one another, yet most calculators treat tax brackets, withdrawal sequences and Social Security timing as independent inputs. Claude Opus 5.5 connects them. It synthesizes across a person's full set of financial documents before it builds anything, then reasons through how those variables cascade over decades.

The result is a stress test. Opus 5.5 tests the plan against a full range of possible outcomes, traces how each risk passes through the rest of the plan, and builds a model that the user can adjust. Three things come out of the work: a working financial model with probability distributions across the modeled scenarios, an interactive scenario explorer, and a clear action plan.

A retirement analysis from Opus 5.5 can contain a financial snapshot, Monte Carlo results, a list of vulnerabilities, and the strategies with the largest modeled impact. Monte Carlo results summarize many simulated outcomes as an estimated success rate, the median portfolio at key ages, and the 10th-percentile downside. These figures shift meaningfully when the underlying assumptions change. One vulnerability the analysis can flag is sequence-of-returns risk, where the timing of a downturn matters. In one sample plan, a bear market in the first two retirement years cut the estimated success rate significantly, while the same downturn a decade later barely registered.

The outputs have limits. They rest on the documents and inputs provided and on general financial principles, and they do not account for the full financial picture, tax situation or personal circumstances the way a licensed advisor would. Any strategy should be reviewed with a qualified financial professional, such as a fee-only financial planner or CPA, before the user acts on it.